**LiteLLM routing in τ²-bench**

τ²-bench, Sierra's benchmark for agentic tool use, routes its model calls through LiteLLM. Claude models are therefore addressed in the form `anthropic/claude-<id>`, as the τ-bench setup guide of Anthropic's "Picking the Right Model" workshop notes. The guide's smoke test uses this form for both the agent and the simulated user:

```bash
--agent-llm anthropic/claude-haiku-4-5
--user-llm anthropic/claude-haiku-4-5
```